Hunting through the container's filesystem for a log file, the developer of a car-wash chain's shift-swapping agent comes up empty. He needs yesterday's errors.

The self-hosted Claude Managed Agents server keeps no log files. It writes its log to standard error, and when it runs under Docker, Kubernetes, or a service manager, that system collects the log from there. Yesterday's errors are wherever that system, or the log pipeline behind it, put them.

If he also wants the lines delivered to an OpenTelemetry collector, he sets one environment variable:

```bash
OTEL_LOGS_EXPORTER=otlp
```

The server then sends its log lines to the collector in addition to writing them to standard error. Those lines can identify people, which he should factor in when deciding who gets access to the collector's data.